Pinning model inference to `"us"` is priced at 1.1× in Claude Managed Agents, and it relocates neither stored data nor the sandbox. The pin needs a Claude 4.6 or later model (earlier models get a 400) and a value permitted by the workspace's `allowed_inference_geos`. Without a pin, the workspace's default geo applies. Agents in a multiagent roster must either all carry the same pin or all carry none. A single session can get its own pin by overriding `model` through `agent_with_overrides`. The setting that controls this is `inference_geo`.